**Where CARTO MCP Server queries run**

The CARTO MCP Server, which connects Claude to CARTO through the Model Context Protocol, has its queries run in the customer's connected data warehouse or lakehouse. CARTO's Claude marketplace listing gives six examples of such systems: BigQuery, Snowflake, Databricks, Amazon Redshift, Oracle and PostgreSQL. They are introduced with "such as", so they serve as examples of connected systems.